`claude remote-control --help` lists the options that belong to Claude Code's Remote Control command itself. It is the place to look after the error saying that a flag before `remote-control` "is not carried over to the sessions Remote Control starts". The fix for that error is to remove the global flag from in front of the verb and give Remote Control's own options after it. For a settings file, the working form is:

```text
claude remote-control --settings <file>
```